**Argument names for the Vertex AI client in PHP**

*Quick one: what do I call the location and project parameters when building Anthropic's PHP client for Google Vertex AI? I keep guessing wrong.*

They are the named arguments `region:` and `projectId:`, passed to the static method `Vertex\Client::fromEnvironment()`:

```php
use Anthropic\Vertex;

$client = Vertex\Client::fromEnvironment(
    region: 'global',
    projectId: 'my-project-id',
);
```

Replace `'my-project-id'` with your own project's ID. The import is the namespace `Anthropic\Vertex`, which is why the class appears as `Vertex\Client` in the call. Its constructor is private, so `new` is not an option here. One dependency has to be in place before this runs: the Vertex AI client needs the `google/auth` package, installed with `composer require google/auth`.